Coding alone accounted for over 50% of AI usage in lower-adoption countries, whereas regions with high adoption spread their usage across business operations, science and education. Organizations, too, tend to move beyond their first use cases as adoption matures, something the 2026 State of AI Agents Report considers worth planning for. The geographic contrast is a finding of Anthropic's 2025 Economic Index.